Latency and token use climb with each sequential tool call when every result has to enter Claude's context and be reasoned about before the next call is made. Most of that intermediate data goes unused afterward. A three-step chain (read profile, look up orders, check inventory) pays this cost three times, once per call. On the Claude API, this pattern of one round trip per call is how standard tool use operates.